The Message Batches API lets a client poll for results, so it does not require an uninterrupted network connection. That design can help manage the risk of network issues on long Claude requests, since networks differ in reliability. It is one of two options, alongside the streaming Messages API, to consider for requests that run over 10 minutes.